Enterprise value (EV) multiples divide a company's enterprise value by an operating figure. For trading comps, the valuation reference of the initiating-coverage skill in Anthropic's equity-research plugin (anthropics/financial-services repository) names three. EV/Revenue suits early-stage, high-growth or unprofitable companies, such as tech or pre-profit biotech. EV/EBITDA, based on earnings before interest, taxes, depreciation and amortization, is the most common and suits capital-intensive industries such as manufacturing and telecom. EV/EBIT, based on earnings before interest and taxes, is useful when depreciation and amortization vary significantly.